Aiko has received a short code from Zoom after a test user approved her sales-coaching app, and she needs to turn it into something her server can use to call Zoom's API. She is porting from a JavaScript sample to another language and wants the raw request.

The Zoom Apps SDK OAuth reference in the Zoom plugin (Anthropic's knowledge-work-plugins repository) spells out this token exchange:

```
POST https://zoom.us/oauth/token

Headers:
  Authorization: Basic base64(CLIENT_ID:CLIENT_SECRET)

Parameters:
  grant_type=authorization_code
  code=AUTH_CODE
  redirect_uri=YOUR_REDIRECT_URI
  code_verifier=PKCE_VERIFIER
```

The header holds the app's client ID and client secret, joined by a colon and base64-encoded. The `code` is the authorization code Aiko received, and `redirect_uri` is her app's redirect URI. The `code_verifier` is the verifier from the PKCE (Proof Key for Code Exchange) pair, which all Zoom Apps OAuth must use and which her server has kept without exposing it to the client.